**`agents.create` has no place in the request path**

`agents.create` (written `client.beta.agents.create` in the Ruby SDK) provisions a persistent agent in Claude Managed Agents. A production application runs it during setup, a single time, and keeps the ID it returns. The request path, meaning the code that executes for each incoming request, leaves that call alone and only starts sessions:

```ruby
def start_session(client, agent_id, environment_id)
  client.beta.sessions.create(
    agent: agent_id,
    environment_id: environment_id
  )
end
```